No hosted service or supported product stands behind the open-source starting point for commerce agents on Claude, so a developer who adopts it forks the code and adapts it. What the fork provides is a pair of agents. One serves the people operating a store, whether in-house operations staff or third-party sellers on the business's platform, and the other serves customers shopping in the business's app. These are the merchant agent and the shopping agent, and the blueprint holding both is called Claude for commerce.